**Advisor tool: server-side inference and the paused-turn exception**

The advisor tool (Claude API, beta) runs its advisor model on Anthropic's servers as a separate inference pass. That pass happens within the same `/v1/messages` request in which the executor model, the one doing the task, asked for advice, so your application makes no extra round trips. A single exception exists: when a turn pauses mid-call, you resume it by sending a follow-up request.